# Questions and Answers: Claude SSO with Microsoft Entra ID

**The Entra admin center puts Claude under "Enterprise applications." Does single sign-on (SSO) require a Claude Enterprise plan?**

No. Microsoft uses "Enterprise applications" as its term for any app you integrate, and the name says nothing about the Claude plan type. A Team plan adds Claude in that same area of Entra.

**Is any part of the setup limited by plan or license?**

SCIM provisioning is. It is offered on Claude Enterprise plans and eligible Console organizations only, and it requires a Microsoft Entra ID P1 or P2 license. Team plans leave out the SCIM step and can use JIT (just-in-time) provisioning instead.

**Which file does Claude's side of the setup need from Entra?**

It needs the Federation Metadata XML. As part of the SAML configuration for the Claude application, download that file from Entra. Upload it when prompted in the WorkOS setup flow, the guided process in Claude's Identity and access settings.

**What should the email claim send?**

In **Attributes & Claims**, set the email claim to `user.mail`, or to the same attribute that SCIM will use.

**What should a request to Support contain?**

If you run into issues with Microsoft Entra ID SSO, send Claude's Support team your Entra tenant ID along with a screenshot of your SAML configuration.